The error `domain_already_exists` comes back with status `409` when a domain entry is added again to a Claude Tag Bundle that already holds it. Its counterpart for Bundle credentials is `credential_already_exists`, also a `409`. In both cases the Claude Tag API (in beta, for Claude Enterprise organizations only) creates no duplicate, which is why adding a credential or a domain entry counts among the changes that are safe to repeat.